Two changes get a Go program past `streaming is required for operations that may take longer than 10 minutes`, the error that the Anthropic Go SDK returns when `MaxTokens` suggests that a non-streaming Messages request could exceed 10 minutes. Setting a context timeout is not one of them. One option keeps the call non-streaming: give the client or the request a non-zero `option.WithRequestTimeout()` that leaves enough time for the response, accepting that an idle connection may still drop. The recommended option is to stream the response by calling `client.Messages.NewStreaming()`.